When a big batch of Claude requests with heavy web searching completes more slowly than expected, throttling is a possible explanation. The Message Batches API throttles requests from the web search tool to protect shared capacity, and it applies that throttle at the organization level. Completion time can therefore stretch for large batches containing many searches.